The manager of a holiday rental business wants to compare four hero images for the first week of a campaign and pick one. A reply listing them one under another, each with its own title, shows him only gray boxes.

The gotchas file of the canva-creator skill in Anthropic's small-business plugin notes that listing designs as separate image blocks ("Hero 1 / [image] / Hero 2 / [image]") makes them render as broken gray "Show Image" placeholders. Presenting all designs together in one grouped response triggers Cowork's side-by-side carousel, which renders correctly.

So the skill has Claude group the designs and add a single prompt below the carousel:

```
Here are 4 hero designs for Week 1. Scroll through the carousel
above and let me know which one to keep.
```